Amar Goel, Bito's CEO, said "Bito Wingman pushes the boundaries of 'coding' in 2025," a remark that pointed to a move from assistive tools toward agentic systems acting on developers' behalf. Wingman is Bito's coding agent. Goel also said, "Anthropic's innovation and platform accessibility are crucial to Bito's mission to redefine developer productivity."